A DeFi desk's accountant sees thousands of outflows from one wallet and suspects they mix several kinds of contract call. For each significant group, the tres-rollup-rules skill in the TRES Finance plugin for Claude Code has Claude drill down by method, returning the count plus the average and maximum amount:

```graphql
query DrillMethod($ts_Gte: DateTime, $ts_Lte: DateTime, $belongsTo_In: [ID], $asset_In: [ID], $balanceFactor: Float) {
  subTransaction(
    timestamp_Gte: $ts_Gte, timestamp_Lte: $ts_Lte,
    belongsTo_In: $belongsTo_In, asset_In: $asset_In, balanceFactor: $balanceFactor,
    excludeRollups: true,
    groupBy: ["tx__method_id"],
    aggregations: [
      { field: id, function: COUNT, alias: "count" },
      { field: amount, function: AVG, alias: "avgAmount" },
      { field: amount, function: MAX, alias: "maxAmount" }
    ]
  ) {
    groupedAggregations { groupKey results { alias value } }
  }
}
```

An optional repeat of the same shape with `groupBy: ["type"]` shows whether one sub-transaction type dominates the group. That repeat is useful only when a rollup rule narrowed by `subtxType` is intended.